A financial analyst worries that an AI tool will read her workbook as a flat stream of text, and that any slides it makes will look careless.

Anthropic's Box case study addresses both concerns for the Box Agent, Box's AI agent. With Claude's pre-built skills, the agent analyzes spreadsheets using their full structure rather than just text extracted by RAG (retrieval-augmented generation), and the case study says spreadsheet analysis benefits from that structure. For slides, it notes that PowerPoint generation depends on judgment that is hard to specify, let alone replicate. Darryl Sladden, Staff Product Manager for AI at Box, said: "PowerPoint files have a lot of taste." He added: "It's really the designer's mind that I always find is most valuable, that it's actually been trained in."